`client.Files.Download(fileId)` is the Files API call that fetches the output of an Agent Skill in the Anthropic C# SDK for the Claude API. The call returns a response object, and a second step is needed to get at the content: calling `ReadAsStream()` on that response. Files API types for `client.Files` live in the `Anthropic.Models.Files` namespace, and Agent Skills are a non-beta feature.

```csharp
// Step 1: client.Files.Download(fileId)
// Step 2: ReadAsStream() on the response returned by step 1
```